**Internal sites direct, everything else through the proxy**

At a university, Aisha maintains a small script that tells each computer to reach campus servers directly and send other traffic through one of two proxies. She expects to rebuild those rules by hand for Claude Desktop on 3P (third-party).

For the app, meaning the Claude Desktop window, there is nothing to rebuild. With no proxy-related configuration, it follows the operating system's proxy settings. That includes a PAC (proxy auto-configuration) script like Aisha's, or automatic proxy detection, if the OS is set up that way.

PAC rules are evaluated per request. Different hosts can go to different proxies or connect directly, exactly as the script says. Aisha leaves the OS settings alone. This per-request behavior describes the app; the agent (the Claude Code engine) does not read the OS settings itself and is handed at most one proxy when a session starts.